A single host can serve several concurrent self-hosted Claude Managed Agents sessions (beta) that attach the same memory store, provided those sessions don't share a filesystem. The obstacle is the path: the store has to appear at one identical location for each of them, which rules out simultaneous mounts on one filesystem. The arrangement that hands each session a separate filesystem with no further work is to run one sandbox per session.